The `-limit` suffix on a Claude API rate limit header marks a ceiling: the maximum allowed within any rate limit period. Four `anthropic-ratelimit-*` headers use it. `anthropic-ratelimit-requests-limit` gives the maximum number of requests, and `anthropic-ratelimit-tokens-limit` gives the maximum number of tokens. `anthropic-ratelimit-input-tokens-limit` does the same for input tokens, and `anthropic-ratelimit-output-tokens-limit` does it for output tokens.